The nda-review skill in Anthropic's commercial-legal plugin makes an argument about how the size of an edit affects trust. A surgical redline is one made of small, targeted changes rather than a rewritten clause. The skill states: "A client who receives a surgical redline trusts that you read carefully. A client who receives a wholesale replacement wonders whether you read at all." It offers this as a reason for Claude to keep NDA edits small.